**Making a hook or rule apply to all sessions**

Sessions in a Claude Code self-hosted environment (public beta, Team and Enterprise) can start in different directories, which makes repository settings unreliable for a hook or permission rule that must always apply. Host-level configuration avoids this, because the runner seeds it into each session. Paths need care: for `Edit` and `Read` rules, use the home-relative `~/` form or the absolute `//` form, since anything else resolves from the current directory or the settings source. The file to edit on the runner host is `~/.claude/settings.json`.